**Truncate an overlong search query or reject it: did Anthropic see one choice score better?**

I'm designing a search tool for a research agent.

**Answer:** Anthropic tested both on DeepResearch Bench II and found no measurable change. Its tool cut queries over 120 characters at the last whole word, which hit 57% to 59% of pre-release Claude Fable 5.2's searches. On November 6 and 7, 2026, Fable 5.2 and Claude Opus 5.5 ran three more times each in two sets, one cutting and one refusing.

On the 43 tasks scored in both, Fable 5.2 at `high` trailed Opus 5.5 by 0.9 points with cutting (95% interval 1.0 above to 2.7 below) and by 1.9 with refusal. The 1.0-point difference had an interval from 0.8 smaller to 2.8 larger.